**Figma UI kit for MCP Apps for Claude**

The Figma UI kit for MCP Apps for Claude is a community Figma file containing components and patterns that designers can use as a starting point. It is meant for people designing MCP Apps, the interactive interfaces that appear within Claude's conversational flow. The kit is at https://www.figma.com/community/file/1597641111449594397/mcp-apps-for-claude.